# Questions and Answers on nf-core ATAC-seq Problems

The answers below come from the troubleshooting reference of the nextflow-development skill, which Anthropic publishes within the bio-research plugin of its knowledge-work-plugins repository.

**My FRiP score is low. Where do I look?**
Check library complexity in the `plotFingerprint/` directory. A low FRiP (fraction of reads in peaks) score may be a sign of over-transposition.

**The pipeline called only a few peaks. What can I change?**
There are two options. Lower the threshold with `--macs_qvalue 0.1`, or use broad peaks by setting `--narrow_peak false`.

**Should a high level of duplicates worry me?**
For low-input samples it is normal, and the pipeline removes duplicates by default. Deeper sequencing is something to consider.

**Resume is not working. What now?**
This advice applies to nf-core pipelines generally. Check first that the work directory exists, and force a clean restart if necessary, bearing in mind that the restart loses the cache:

```bash
# Check work directory exists
ls -la work/

# Force clean restart (loses cache)
rm -rf work/ .nextflow*
nextflow run nf-core/<pipeline> ...
```

**None of these fixes match my problem. Where can I get help?**
Three steps are listed in order. Read `.nextflow.log` for error details, then search the nf-core Slack (https://nf-co.re/join), and finally open an issue at https://github.com/nf-core/<pipeline>/issues, where `<pipeline>` is the name of the pipeline.